Volunteers at a community theater want short summaries of rehearsal notes. The notes are exposed as resources, addressed by URI, on a Model Context Protocol (MCP) server, and the developer has been unpacking each one into a string himself. The Anthropic Python SDK's client-side helper `mcp_resource_to_content` converts an MCP resource into a Claude API content block, which can sit in a user message beside ordinary text blocks. Here `mcp_client` is his initialized MCP `ClientSession` and `client` is `AsyncAnthropic()`:

```python
from anthropic.lib.tools.mcp import mcp_resource_to_content

resource = await mcp_client.read_resource(uri="file:///path/to/doc.txt")
response = await client.beta.messages.create(
    model="claude-opus-5-6",
    max_tokens=1024,
    messages=[
        {
            "role": "user",
            "content": [
                mcp_resource_to_content(resource),
                {"type": "text", "text": "Summarize this document"},
            ],
        }
    ],
)
```

The converted resource and the instruction share one `content` list. Installing `anthropic[mcp]` on Python 3.10 or later supplies the helper.